**Finding which Slack channels and workspaces a Claude Tag Bundle is attached to**

An organization that wants to see the Slack channels and Slack workspaces one of its Claude Tag Bundles is attached to can ask the Claude API. The request is a GET to `/v1/organizations/claude_tag/bundles/{bundle_id}/targets`, with `{bundle_id}` replaced by the identifier of the Bundle. This beta operation is named List Bundle Targets, and its results cover just those channels and workspaces that belong to the organization.